**PHP SDK: my `OverloadedException` block never runs when the Claude API returns 529. It sits right under `InternalServerException`. What's wrong, and will the same thing bite our other services?**

The position is the problem. `InternalServerException` catches every 5xx, 529 included, so it takes the error before your narrower block sees it. Swap the two:

```php
} catch (OverloadedException $e) {
    // 529
} catch (InternalServerException $e) {
    // every other 5xx
}
```

Java and Ruby follow the same rule, because a class there also catches its subclasses. Rust needs the same ordering for a different reason: the first `match` arm that fits wins, so the narrower pattern goes above the broader one. Go has no class hierarchy to arrange. Its SDK has a single error type, `*anthropic.Error`, and you compare that value's fields.